**If I run the `unit-economics` command from Anthropic's private-equity plugin with no company or file, it should ask me for one, right?**

Right. The `unit-economics` slash command, part of the private-equity plugin in Anthropic's `anthropics/financial-services` repository, accepts either a company name or a path to data as its argument. Its front matter shows this hint:

```
argument-hint: "[company name or path to data]"
```

The command file covers both cases. When a company or a file is supplied, Claude is told to use it. When neither is supplied, Claude is told to ask the user for two things: the target and the data that is available. The wording in the file is "If a company or file is provided, use it. Otherwise ask the user for the target and available data."